**Q: After a quick setup of the law-student plugin, my config has `[DEFAULT]` all over it. Those are just the settings I wasn't asked about, correct?**

Correct. On the quick start path, the `cold-start-interview` skill in Anthropic's anthropics/claude-for-legal repository tells Claude to ask only the basics: who you are, what you're studying and your bar jurisdiction if applicable. Everything else in the config gets a `[DEFAULT]` marker.

Claude is then told to close by saying you can start using the commands, and that sensible defaults were used for case-brief format, flashcard style and outlining conventions. The closing message adds: "When a skill's output feels off, that's usually a default you should tune — it'll tell you which." It also points you to `/law-student:cold-start-interview --full` for the whole interview.